An operations manager at a furniture workshop has inherited a forty-page safety manual that lives in Google Docs. Its formatting is inconsistent, one chapter is out of date, a topic is missing entirely, and the file is full of tables and photos spread across several tabs. He wonders how much of the cleanup Claude could handle, or whether it only deals with plain paragraphs.

Connecting Google Docs to Claude through the Google Docs listing in the Claude marketplace covers each of these jobs. Claude can summarize a document, rewrite sections, add new ones, and fix formatting. It can also work with tables, images, headers, and tabs, so the manual's structure is within reach along with its prose. The manager links the manual, asks first for a summary to get his bearings, then asks Claude to rewrite the outdated chapter, add the missing section, and fix the formatting.